Omar is designing a spreadsheet that records every container of agent memories his architecture firm retires on Amazon Bedrock. He needs column headings before the first run and wants them to match what the API sends back.

The relevant call is the beta Archive a Memory Store endpoint of Claude Managed Agents on Amazon Bedrock, `POST /anthropic/v1/memory_stores/{memory_store_id}/archive`, which irreversibly archives a memory store (a named container for agent memories). Its example 200 response is the memory store object with eleven fields: `id`, `archived_at`, `backend`, `created_at`, `created_by`, `description`, `metadata`, `name`, `resource_arn`, `type` and `updated_at`. The value of `type` is `"memory_store"`.

In that example, `backend`, `created_by` and `metadata` are JSON objects, while `archived_at` and `resource_arn` are `null`, so Omar lets his import script accept nested values and nulls.